**I'm new to administering Claude Desktop on 3P and saw a "Location metadata" setting. Does that mean Claude knows which city my users are in?**

It doesn't. The coarse location metadata here is the user's time zone, and Claude is given no city or region whether the setting is on or off.

The managed-configuration key behind the label is `locationMetadataEnabled`, a boolean available since version 20.10192.0. It is on unless you set it to `false`. While it is on, each user can switch it off individually in **Settings → Privacy**. The reverse isn't possible: once the organization has turned the key off, users can't turn it back on for themselves.